Widening access to an AI coding tool across a massive developer organization was the step that followed a set of successful pilots at one large Japanese technology company, according to a customer case study published by Anthropic. The commitment came from the company's leadership, and it was made after the pilot implementations had worked. The company was Rakuten, and the tool its leaders committed to scaling was Claude Code.